A Claude Tag admin who clicks **Edit** next to the saved session retention period gets through to **Data and privacy** only if their role includes **Privacy** too: **Can view** is enough to open the period there, while changing it takes **Can manage**. Both Owners and Claude Tag admins can read the saved value, an Enterprise plan setting for deleting inactive Slack sessions, from the Claude Tag settings page. It appears in **Organization settings > Claude Tag** on the **Retention policy** row.